A QA engineer at an insurance software vendor is tightening the error handling in a script that registers machine identities. Today it prints "forbidden" for every failure, which tells the on-call person little. The Claude API's beta Create Service Account endpoint, `POST /v1/organizations/service_accounts`, has one endpoint-specific error code: `sandbox_egress_restricted`, returned with HTTP status 403. The code is the value of `error.details.error_code` in the response body, so the status line alone does not show it.

She changes the script to parse the body on failure, read `error.details.error_code`, and log `sandbox_egress_restricted` by name when it appears. She keeps a fallback branch too, because any method can also return the general HTTP errors, and she handles HTTP 409 separately, which this endpoint returns for a duplicate `name`.